**How to Look Up a Method in Zoom's Meeting SDK for Unreal**

These steps follow the description of Zoom's Unreal API reference given in the Unreal Reference Map, a file in the Zoom plugin of Anthropic's knowledge-work-plugins GitHub repository. "Wrapper" here means the Unreal layer, in C++ or Blueprint form, over the base Meeting SDK.

1. Open the API reference at https://marketplacefront.zoom.us/sdk/meeting/unreal/MSDKUnrealSDKreferencedocs.html and find the interface or controller that holds the method. According to the map, many wrapper interfaces and controllers are listed there.

2. Check where the method can be called. The map reports that availability across the C++ and Blueprint wrappers is documented explicitly, so confirm the method against the wrapper you are working in.

3. See whether the wrapper departs from the base SDK. The reference, as the map describes it, notes methods that the wrapper modifies and methods that it adds relative to base Meeting SDK behavior.

4. For behavior that the wrapper leaves unchanged, go to the Windows SDK reference. The map says that the Unreal reference sends developers there for unchanged base semantics.

5. Keep the map's two drift signals in mind, that is, the kinds of change or mismatch across versions that it says to watch. One is the wrapper's version trailing the latest native platform SDK versions. The other is Blueprint nodes whose names or signatures have changed between Unreal wrapper releases, which matters when moving a project from one release to another.